# Where the server package goes in package.json

Chiara's organization has Verified status, and she is pinning her plugin's MCP server with an npm lockfile for the Claude plugin directory. The server starts as `npx -y <package>@1.2.3`. Her `package.json` lists that package as a development dependency with a version range, and it forces the version of another library through `overrides`. A colleague suggests simply giving the file the same name as the package.

None of that satisfies the npm lockfile form. The package must appear under `dependencies` at the exact version the server runs, and under no other list:

```json
{
  "dependencies": {
    "<package>": "1.2.3"
  }
}
```

The file can have no `overrides` or `resolutions`. Naming your own `package.json` after the package doesn't count, so the colleague's shortcut fails. Chiara then commits a `package-lock.json` that matches.